**`~/.claude/jobs/<id>/` is not a stable interface**

The directory `~/.claude/jobs/<id>/` holds files for one Claude Code background session, the kind listed in agent view (research preview). Those files are not a stable interface. If a session or another program writes values to `state`, `detail`, `tempo` or `needs`, the next update replaces them. A session that should report progress in its own words can write a separate file, for example under `$CLAUDE_JOB_DIR/tmp`, and leave `state.json` unedited. Each background session has `CLAUDE_JOB_DIR` set to its jobs directory.